The base path that the tres-ledger-link skill uses for every link is the address of the Transactions tab in the TRES Finance ledger:

```
https://<org-subdomain>.tres.finance/ledger
```

Here `<org-subdomain>` stands for the organization's own subdomain. No path segment follows `/ledger`, because that bare path is the Transactions tab. Filters are added by appending `?` and then a query string. The skill is part of the TRES Finance plugin for Claude Code.